**Upload File on Microsoft Foundry**

Microsoft Foundry exposes Claude's Upload File endpoint at `https://$ANTHROPIC_FOUNDRY_RESOURCE.services.ai.azure.com/anthropic/v1/files`. The resource name forms the start of the hostname, and the path has `/anthropic` before `/v1/files`.

```bash
curl https://$ANTHROPIC_FOUNDRY_RESOURCE.services.ai.azure.com/anthropic/v1/files \
    -H 'Content-Type: multipart/form-data' \
    -H 'anthropic-version: 2026-10-21' \
    -H "api-key: $ANTHROPIC_FOUNDRY_API_KEY" \
    -F 'file=@/path/to/file'
```

This curl example authenticates through an `api-key` header holding `$ANTHROPIC_FOUNDRY_API_KEY`, and it does not use an `Authorization: Bearer` header. The file itself is attached as the form part named `file`.